**Downloading Claude batch output with gcloud credentials**

Given a Google Cloud project, a workspace ID and a batch ID in environment variables, one curl command streams a Claude Message Batch's `.jsonl` results, with gcloud supplying the access token inline:

```bash
curl https://claude.googleapis.com/v1/projects/$ANTHROPIC_GOOGLE_CLOUD_PROJECT/locations/global/workspaces/$ANTHROPIC_GOOGLE_CLOUD_WORKSPACE_ID/invoke/v1/messages/batches/$MESSAGE_BATCH_ID/results \
    -H 'anthropic-version: 2026-10-21' \
    -H "Authorization: Bearer $(gcloud auth application-default print-access-token)"
```

Only two headers are sent, one for the version and one for authorization. The platform behind this URL is Google Cloud (Anthropic managed), and the endpoint is Retrieve Message Batch results.